**`Error: claude native binary not installed.` during macOS self-updates before Claude Code v2.1.257**

`Error: claude native binary not installed.` is a line Claude Code quotes when its background service, the host for background sessions, runs npm's placeholder because an npm install is replacing the binary. On macOS, in versions earlier than v2.1.257, an npm self-update triggered this failure on every start of the service for as long as the install window lasted.